# Design Note: What Domain Verification Does and Does Not Change in Claude

**Context.** An organization on a Claude Team or Enterprise plan, or a Claude Console organization, verifies its company domain before it configures single sign-on (SSO). This note records where that step sits and what it affects.

**What comes earlier.** The organization should first understand parent organizations, work out its setup path, and complete any prerequisites, of which merging organizations is one example. Anthropic's considerations guide for SSO and JIT/SCIM provisioning covers these topics.

**Who runs the flow.** Anthropic uses WorkOS as its provider for both domain verification and SSO setup, with more details in Anthropic's Subprocessor List. An administrator configuring SSO or provisioning features is taken through a WorkOS setup flow, and the WorkOS Integration documentation is the place to look up the company's Identity Provider (IdP), the service staff use to log in to third-party applications.

**What verification establishes.** It proves ownership of the domain. After that, SSO can be configured for accounts with the company's domain.

**What it leaves alone.** Verification by itself does not alter existing users' ability to reach Anthropic's products. Their access is affected only when SSO is both set up and explicitly enforced.

**What it unlocks.** A verified domain adds a **Restrict organization creation** toggle under **Security** on the Organization and access settings page. Turning it on stops users from creating new Claude or Console organizations with the verified domains, and that restriction includes personal accounts.